To find out who consumed the most tokens in a Claude for Government organization during a chosen window, an owner reads the Top users table on the Analytics page. A person's numbers there add up everything they did in every product. The list stops at 100 individuals and reports the count of those left off. Someone who transferred in from another organization doesn't bring earlier usage along, since it remains with their former organization.